Scoring code that works on short replies can still fall over when a model writes at great length. A developer building an eval on Claude Platform should therefore work out the longest response a model could reasonably return and confirm that the scorer copes with it. Any truncation, timeout or crash at that length means the scorer needs fixing. In grader design this requirement is called handling large outputs.